One standard feature suite, with additional features obtainable through sales: that became the arrangement for Claude API customers on October 8, 2024. The standard suite was not newly invented for the occasion, since it had gone by the name Build until then. Anthropic introduced this structure by deprecating its two named plans, Build and Scale, on the same date.